A team planning an agent that navigates websites on Claude's behalf should settle two questions first. Will the agent run in Managed Agents? If so, Claude can't use the browser use tool there. Which model will it call? Opus qualifies from version 4.8 onward and Sonnet from version 5 onward; Haiku 5.5 qualifies, and so do the Fable and Mythos models. Those are the availability terms of the Claude API's client-side browser use tool, declared with the type `browser_toolset_20260801`.